**Cloud-related commands are refused in a HIPAA organization**

In a Claude Enterprise organization with the HIPAA configuration applied, cloud sessions and Remote Control may be off, and Claude Code then rejects the features that depend on them. Restoring access requires the unified HIPAA configuration, rather than the earlier one, plus an Owner who turns the features on. Until both conditions are met, developers in the terminal see three things refused: Remote Control, the `/teleport` command, and the `--cloud` flag.